To tell from a pipeline log what Claude did and what the triggering engineer did, every non-interactive run needs to act under the agent's own identity. That record accompanies three controls: permission tiers per environment, branch protection that leaves no direct path to main, and a production deploy hook that holds the release until a named release manager gives authorization. Together the controls enforce what Anthropic's AI-native SDLC playbook calls the governing principle of its CI/CD play, that "the agent may act up to the production gate and cannot pass it."